When a job involves several open pages, such as reading details in one tab and acting on them in another, the pages should sit together in one Chrome tab group. Every tab within the same group is visible to Claude and available for it to work in. This behavior belongs to Claude in Chrome, the extension for paid plans, where it goes by the name tab group awareness.